To label requests by museum, the developer of an audio guide platform started writing an HTTP interceptor that injects a custom header into every Claude call. The interceptor isn't needed.

Each museum has a Claude API user profile, a per-customer record with a `uprof_` ID. The Anthropic SDK and the `ant` CLI add the `anthropic-user-profile-id` header themselves once `user_profile_id` is set. In Python:

```python
client = anthropic.Anthropic()

message = client.messages.create(
    model="claude-opus-5-6",
    max_tokens=1024,
    messages=[{"role": "user", "content": "Hello, Claude"}],
    user_profile_id=profile_id,
)
```

`profile_id` is the museum's stored `uprof_` ID. The spelling differs elsewhere: Java uses `.userProfileId()`, PHP uses `userProfileID`, both C# and Go use `UserProfileID`, and the CLI flag is `--user-profile-id`.